Saved Claude for Outlook conversations are deleted when a user signs out, and signing out then back in with the new token is required whenever a hand-typed LLM gateway token rotates. That requirement holds for any gateway token entered manually in the UI of the Claude Office add-ins. Admins who want to spare users the sign-out can deliver the gateway configuration through a bootstrap endpoint, because the add-in then renews the token by itself.